**Q: I signed up for Claude Max two days ago, and I can't claim the monthly API credits everyone mentions. Did I do something wrong?**

Probably not; your subscription is just too new. New subscribers can claim the monthly Claude Platform API credits only once they've been on an eligible plan for seven days, so you have five more days to wait. The eligible plans are Max, Ultra, and Team. Time on the plan isn't the only condition: the subscription also has to be active and in good standing. Once both conditions are met, you can claim the credits on claude.ai in a web browser.